**`serverUrl` patterns without a port**

A `serverUrl` pattern in Claude Code's `allowedMcpServers` or `deniedMcpServers` list that gives no port is matched according to how its hostname is written. A fully written hostname matches only the scheme's default port, which is 443 for `https` and 80 for `http`. A hostname that contains `*` matches every port. In this allowlist, the first entry allows port 443 only, and the second allows any subdomain of `example.com` on any port:

```json
{
  "allowedMcpServers": [
    { "serverUrl": "https://mcp.example.com/*" },
    { "serverUrl": "https://*.example.com/*" }
  ]
}
```